Picture a repository assistant, built on the Claude Messages API with `claude-sonnet-5-5`, that reads file after file while its chat window stays blank. The team wants a line of status per step, and it doesn't want the model's reasoning displayed. Either need, the quiet interface or the reasoning-free status line, points to the same feature: progress updates, which are Claude's brief notes between tool calls. Their display setting is in beta, so requests set `thinking.display` to `"updates"` and include `thinking-display-updates-2026-08-18`.